**Letting Claude work on files without asking**

For a non-interactive Claude Code run that should read existing files, change them, and create new ones with no permission prompt, name three tools in the `--allowedTools` flag: `Read`, `Edit`, and `Write`. Not every file operation is covered by this. Writing to a protected path and reading from a network path are among the exceptions that the listing doesn't approve.

```bash
claude -p "Find and fix the bug in auth.py" --allowedTools "Read,Edit,Write"
```